Last year a general counsel's company closed a very large acquisition. This quarter it is buying a much smaller business, and he worries that his usual cutoff for which contracts get reviewed is set too high for it.

The corporate-legal plugin in Anthropic's claude-for-legal repository handles this in its per-deal setup, which is part of the M&A module. When he runs `/corporate-legal:cold-start-interview --new-deal`, the cold-start-interview skill has Claude ask about any deal-specific threshold differences. The question is there because review thresholds vary with deal size. The skill's own example is that "a $50M deal may review smaller contracts than a $1B deal."

He answers with the lower cutoff for this deal. It is written to the deal's `deal-context.md` file, which takes precedence over the house config on conflicts, while the house approach stays in the plugin config.